**Q: Our team ships a WorktreeCreate hook in a Claude Code plugin. It works with `--worktree`, but once I add `--tmux` it's skipped. Why?**

The cause is load order. With `--worktree` and `--tmux` together, Claude Code creates the worktree before it loads plugins, so a WorktreeCreate hook that comes from a plugin doesn't run for that worktree. Define the hook in a settings file instead, and it will run with both flags. If teammates report that the plugin's hook is skipped even without `--tmux`, check their Claude Code version: before v2.1.300, a plugin's WorktreeCreate hook didn't run with `--worktree` alone either.